The `streamingTransporter` option, passed through `Anthropic\RequestOptions`, hands the Anthropic PHP SDK a streaming-capable PSR-18 HTTP client. It addresses a specific problem: with a buffering client, a `foreach` loop over a Claude API stream yields every event at once when the response completes, not incrementally.

```php
use Anthropic\RequestOptions;
use GuzzleHttp\Client as GuzzleClient;

$myStreamingClient = new GuzzleClient(['stream' => true]);
$client = new Client(
    requestOptions: RequestOptions::with(streamingTransporter: $myStreamingClient),
);
```

Installing Guzzle is the other fix, since the SDK configures it for streaming automatically when it is the discovered client.